**A `#VALUE!` error from a reference to another sheet**

If a formula pointing at another worksheet evaluates to `#VALUE!`, a space in the sheet's name may be responsible. Anthropic's xlsx skill explains that such names produce this error when they appear unquoted in the reference. The correction is to wrap the sheet name in single quotes, so a link to a sheet named Assumptions Inputs is written `='Assumptions Inputs'!$B$5`.